nCino Mortgage Admin MCP, a plugin in the Claude marketplace, lets administrators carry out four kinds of work through conversation with Claude. They can onboard loan officers and team members, add and update state licenses, assign people to branches and regions, and restructure the org. The plugin's listing presents this conversational route as an alternative to clicking through the console.